Microsoft Foundry, Claude Platform on AWS, Amazon Bedrock (bedrock-runtime included), Claude Models on Google Cloud (Google managed as well as Anthropic managed) and the Claude API all offer a fixed thinking budget at stable status. The models that accept such a budget are `claude-opus-4-5-20251101`, `claude-sonnet-4-6`, `claude-opus-4-6`, `claude-haiku-4-5-20251001` and `claude-mythos-preview`. The budget is set with `budget_tokens`, and the feature's name is extended thinking, a deprecated setting for earlier models.